**How is ScriptSense structured under the hood? One big prompt?**

No. Jumpcut built ScriptSense, its Claude-powered screenplay analysis product, on a multi-step, agentic architecture. According to Anthropic's case study on Jumpcut, that architecture breaks a script down into its core components and works out the plot, character and thematic devices that form the story. The breakdown process involves several prompts and includes subtasks such as summarization and creative analysis. The case study presents this design as the team's answer to standard LLM summaries, which it says miss the nuance and subtext of long screenplays.